EFS, short for Enterprise Frontier Safeguards, gained a new route to customers on December 17, 2026. On that date, Claude Platform began letting approved companies offer EFS to their own eligible customers. Two conditions applied: the company doing the offering had to be approved, and the customers receiving EFS had to be eligible. The ability to offer EFS launched in beta, and a company should check the platforms where it is available.